**Two assistant messages, each one block shorter**

An app asks about the weather in Paris, returns a tool result, gets an answer, then sends more text:

```text
User:      What's the weather in Paris?
Assistant: [thinking 1] [tool_use]
User:      [tool_result, cache breakpoint]
Assistant: [thinking 2] [text]
User:      [text, cache breakpoint]
```

On Claude Haiku 4.5, the Claude API handles the first assistant message as `[tool_use]` alone and the second as `[text]` alone. Both reasoning blocks are gone because the closing user message isn't a tool result. The behavior is stripping of earlier thinking, which is also the default for Claude Sonnet 4.5, Claude Opus 4.1, Claude Opus 4 and Claude Sonnet 4 on platforms still serving them.